`OfClearToolUses20250919` is the union variant that places a tool-result clearing edit in `ContextManagement.Edits` with the Anthropic Go SDK. It points to an `anthropic.BetaClearToolUses20250919EditParam`, which clears old tool results from a Claude API conversation. The edit is beta and needs `anthropic.AnthropicBetaContextManagement2025_06_27` in `Betas`. The numbers 30000, 3 and 5000 here are example values.

```go
Edits: []anthropic.BetaContextManagementConfigEditUnionParam{
    {OfClearToolUses20250919: &anthropic.BetaClearToolUses20250919EditParam{
        Trigger:      anthropic.BetaClearToolUses20250919EditTriggerUnionParam{OfInputTokens: &anthropic.BetaInputTokensTriggerParam{Value: 30000}},
        Keep:         anthropic.BetaToolUsesKeepParam{Value: 3},
        ClearAtLeast: anthropic.BetaInputTokensClearAtLeastParam{Value: 5000},
    }},
},
```